**Processing a Claude response in Java before it is complete**

A Java application that shouldn't wait on the full Claude API response can handle it piece by piece. The Anthropic Java SDK delivers these pieces, called chunks, as `RawMessageStreamEvent` objects from the package `com.anthropic.models.messages`, and each one is available for processing on arrival. The call that produces them is `createStreaming`, which takes a `MessageCreateParams` request (`params` below).

```java
AnthropicClient client = AnthropicOkHttpClient.fromEnv();

try (StreamResponse<RawMessageStreamEvent> streamResponse = client.messages().createStreaming(params)) {
    streamResponse.stream().forEach(chunk -> {
        System.out.println(chunk);
    });
}
```